**I've looked at the `list_dhs_*` tools in the Demographic and Health Surveys MCP for Claude. Is listing all it does, or are there search tools too?**

Listing is not all. In addition to its `list_dhs_*` tools, the Demographic and Health Surveys (DHS) MCP on the Claude marketplace provides five more. Two are search tools, `search_dhs_indicators_by_text` and `search_dhs_indicator_data`. Another two start with `get_`, namely `get_dhs_indicator_profile` and `get_dhs_data_availability`. The fifth is `resolve_dhs_filters`. Together with the nine listing tools, these bring the total to 14 for this MCP, which lets AI tools query the DHS Program's public aggregate-indicator API.